**Q: `claude-opus-5-5` has no date in it, so I assume it's an alias that moves to whatever is newest. Should I worry that my app's model gets swapped without warning?**

That assumption is mistaken. Dateless Claude model IDs such as `claude-opus-5-5`, used from the 4.6 generation onward, are pinned snapshots rather than evergreen pointers. The model behind such an ID doesn't change underneath you.

This holds when you pick the model in Swift through the beta `ClaudeForFoundationModels` package, where the constant `.opus5_5` mirrors the API ID `claude-opus-5-5`. New models arrive in that package as new constants in package releases.